**Timeline: permissions in a Zoom user connection**

This sequence follows the REST API authentication guide of the Zoom plugin, a partner-built plugin in Anthropic's knowledge-work-plugins repository, and tracks how permissions move through User OAuth 2.0.

**At app creation.** The developer builds an OAuth app in the Zoom App Marketplace and configures its required scopes, the named permissions the app asks for. The guide's eight common scopes come in read and write pairs:

| Read scope | Grants | Write scope | Grants |
|---|---|---|---|
| `user:read` | Read user profile | `user:write` | Update user profile |
| `meeting:read` | Read meeting data | `meeting:write` | Create/update meetings |
| `recording:read` | Access recordings | `recording:write` | Manage recordings |
| `phone:read` | Read Zoom Phone data | `phone:write` | Manage Zoom Phone |

**At authorization.** The user is redirected to Zoom and asked to grant permission. Two of the guide's common errors concern permissions. Asking for an unauthorized scope produces `invalid_scope`, which is fixed by requesting only approved scopes. A user who declines produces `access_denied`, and the app should handle that gracefully.

**At the callback.** Once permission is granted, Zoom redirects to the app with a code, which the app exchanges for tokens. The sample token response has `expires_in` set to 3600 and `scope` set to `meeting:read meeting:write user:read`.

**After the exchange.** The guide's Express.js example calls `storeTokens(req.user.id, ...)` to keep three values securely in a database for that user: the access token, the refresh token, and an absolute expiry calculated as `Date.now() + (expires_in * 1000)`. Its last step redirects the user to `/dashboard`.